Two `GET` routes under `/v1/organizations/analytics/` make up Claude Platform's Usage and Cost Analytics API. The `usage` route (`GET /v1/organizations/analytics/usage`) returns token counts together with request counts, and the `cost` route (`GET /v1/organizations/analytics/cost`) returns cost expressed in USD. Because the API is in beta, both routes have the same header requirement: every request carries an `anthropic-version` header and the beta header shown here.

```text
anthropic-beta: analytics-usage-cost-2026-08-24
```